An agent scope's default source repos, the list of GitHub repos that @Claude auto-clones into new sessions, depend on a separate setting. The `config-guide` skill of the claude-tag-troubleshoot plugin states that a repo must be permitted in an identity profile's repository permissions before it can appear as a default source. Naming a repo in the default list does not by itself grant access to it; the ability to read or write comes from the identity profile.